A tutoring assistant deep into a long session may need the student's last two exchanges intact while everything earlier collapses into a summary. The Claude Messages API handles this when the application sends only the earlier messages with `"compaction": { "type": "summarize" }`, then places the returned block ahead of the untouched exchanges. The technique is called keep-tail compaction. It has beta status, is limited to select models such as Claude Sonnet 5.5 and Claude Opus 5.6, and needs the beta `compact-2026-09-04` on both of those requests.